An integration that retrieves sessions from Claude in Chrome, Claude Tag, Claude Science, the new projects experience, or the Claude add-ins for Google Docs, Google Sheets, and Google Slides relies on beta coverage. One that retrieves only Claude for Microsoft 365, Claude Code, or Cowork sessions relies on stable coverage. The product in which a session ran determines which status applies on the local and remote session endpoints of Anthropic's Compliance API.